Once session reviews in self-hosted Claude Managed Agents reach $2,000 USD in a day, counted at list prices, the checks that perform them stop. This cutoff is the daily limit on risk detection, the feature that reviews agent sessions by calling Claude Haiku 5.5. Your server's inference provider bills the calls themselves, while list prices are the basis for measuring spend against the limit.